Kenji keeps one configuration file for a translation service that reaches Claude through several clouds, with a single shared line for the model name. Before he adds Amazon Bedrock, that line needs to become a per-platform setting, because Anthropic's curl examples for the Claude Messages API do not all write the model ID the same way.

The Amazon Bedrock example puts an `anthropic.` prefix on the ID:

```json
"model": "anthropic.claude-opus-5-5"
```

The examples for Claude Platform on AWS and for Google Cloud (Anthropic managed) leave the prefix off:

```json
"model": "claude-opus-5-5"
```

Running on AWS does not by itself call for the prefix. Claude Platform on AWS, at the host `aws-external-anthropic.$AWS_REGION.api.aws`, uses the plain ID, while Amazon Bedrock, at `bedrock-mantle.$AWS_REGION.api.aws`, uses the prefixed one. Kenji should store the model ID beside each platform's URL.